**Briefing: casing and naming in TRES Finance rollup queries**

Several casing conventions sit side by side when reviewing rollup rules, the TRES Finance rules that claim sub-transactions for rolling up. The tres-rollup-review skill in the TRES Finance plugin for Claude Code spells them out. All of its GraphQL goes through the `execute` tool of the TRES Finance MCP connector, which the skill requires.

**Inputs are camelCase.** Variable keys and nested input fields must never be snake_case.

**Stored rules are snake_case.** Rule JSON comes back with names such as `balance_factor`, `min_amount` and `subtx_type`.

**Type values change case by location.** A rule's `subtxType` enum is UPPERCASE. The `subTransaction` filters `type` and `type_In` want the lowercase FinancialAction value, such as `"gas"`, `"fee"` or `"reward"`. With the lowercase form, `type: "<value>"` counts a rule's `subtx_type` exactly, while `type_In: ["gas", "fee"]` approximates the setting `fees: ONLY`.

**Status values are title-case.** The `subTransactionRollupRule` query accepts `"Pending"`, `"Active"` and `"Disabled"`.

**Filter names have their own spelling.** The skill lists these as verified for `subTransaction`. Wallet and asset key use `belongsTo_In` and `asset_In`, and direction uses `balanceFactor` with -1 or 1. Amount bounds are `amount_Gte` and `amount_Lte`, while date bounds are `timestamp_Gte` and `timestamp_Lte`, which take DateTime values. Counterparties go in `sender_Identifier_In` and `recipient_Identifier_In`. A single method id uses `tx_MethodId`, and a list uses `tx_Classification_MethodId_In`. Two switches remove rows: `excludeRollups: true` for already-rolled-up sub-transactions and `excludeGasFees: true` for gas and fees.